The Gmail MCP is an MCP server integration that Anthropic's litigation-legal plugin can use but does not bundle; it must be configured in the user's environment. When it is authenticated, the `/litigation-legal:oc-status` command, which drafts status requests to outside counsel, also creates Gmail drafts in the user's inbox. The plugin gives its two outputs different roles: the markdown files in `oc-status/` are the persistent record, and the Gmail drafts are the action layer.